A contributor to the Anthropic SDK for Go is writing a conversion by hand and worries that an optional number the server never sent will come out looking like a zero.

The review rules in the `REVIEW.md` of anthropics/anthropic-sdk-go address that. A hand-written `ToParam` that sets an optional scalar field, one of type `param.Opt[T]`, is reported as Important if it doesn't use this helper, where `X` stands for the field:

```go
paramutil.ToOpt(r.X, r.JSON.X)
```

The helper keeps absent and `null` apart from zero, which is the distinction he wants to preserve.

The same rules flag a second pattern in hand-written code: a type switch on `AsAny()` that only reads a field the union itself already carries. When the field is on the union, the switch is reported.